Owen, a platform engineer, has an existing Admin API key with the `read:org_audit` scope. He hopes to reuse it in a new job that tests whether the company's public GitHub plugin marketplace would load into claude.ai.

That key will not work for Validate Plugin Marketplace Repository, the Plugins API endpoint at `POST /v1/organizations/plugin_marketplaces/validate_repository`. A scope is a permission carried by the key, and this endpoint accepts an Admin API key with either `read:plugins` or `write:plugins`. Neither `read:org_audit` nor `read:compliance_org_data` grants access.

Owen needs an Admin API key that has one of the two plugin scopes, and `read:plugins` is enough. He sends it in a request header:

```bash
-H "Authorization: Bearer $ANTHROPIC_API_KEY"
```

His organization must also be on Claude Enterprise, because the Plugins API is closed to Claude Platform (Claude Console) organizations and to organizations with HIPAA readiness enabled.